**Q: We've had an Anthropic organization for a while and we have a discount. I figured subscribing to Claude on Google Cloud Marketplace would simply attach our Google Cloud project to that existing organization. Is that how it works?**

It works differently. Subscribing to the Google Cloud Marketplace listing for Claude Models on Google Cloud (Anthropic managed) creates a separate Anthropic organization for your Google Cloud project. That new organization stands apart from any Anthropic organization your company already has. Since you have a discount, Anthropic's advice applies to you: talk to your account representative before you start. Have that conversation first, ahead of subscribing to the Marketplace listing.